The version of your Microsoft Entra tokens decides one choice when you connect an Azure workload to the Claude API in the Claude Console. Tokens whose `ver` claim is `1.0` call for **v1 (sts.windows.net)**, which is the default option. Tokens in v2.0 format call for **v2.0 (login.microsoftonline.com)**. You make this Workload Identity Federation choice in the **Connect workload** wizard, using its **Token issuer** selector.